**Reaching Google Cloud from Claude Tag**

For a Google Cloud service that sits behind Identity-Aware Proxy, a Claude Tag admin creates a custom connector with the type **GCP IAP (with Service Account Key)**. For Google Cloud APIs, where the service account key has to be traded for an access token, the proxy does the exchange under the type **GCP access token (with Service Account Key)**. One warning applies to that second type: downloads of large Go modules and signed URLs can fail when the connector covers Cloud Storage.